**Which Claude API version does my Anthropic SDK actually send?**

I'm new to this. I never picked an API version anywhere in my code, so what am I using, and how do I get onto `2026-10-21`?

**Answer:** The SDK chooses it for you. Requests made through an Anthropic SDK use whichever Claude API version was current when that SDK's major version came out. Moving to `2026-10-21` therefore means upgrading the SDK to the first release that uses it. For example, that release is 2.0.0 for the Python `anthropic` package and 1.0.0 for the TypeScript `@anthropic-ai/sdk` package. One exception applies on Amazon Bedrock: calls to Claude models numbered 4.6 or lower should stay on the SDK version they use today.